**Q: I run a small shop and just installed Anthropic's small-business plugin. What do I need on the HubSpot side before the canva-creator skill can schedule my social posts there?**

You need HubSpot Marketing Hub Professional or a higher plan. The canva-creator skill, part of the small-business plugin in the GitHub repository anthropics/knowledge-work-plugins, includes a document called the HubSpot Campaign Staging Reference, which describes how Claude schedules ("stages") social posts in HubSpot. That reference lists Marketing Hub Professional (or higher) as the requirement. Its API calls go to the base URL `https://api.hubapi.com`, and they authenticate with a Bearer token. The token can come from OAuth 2.0 or be a HubSpot private app token.